# Comparison: `actor` versus `api_key_id` in cost reports

Two dimensions of the Claude API's beta Get Cost By Dimension endpoint (`GET /v1/organizations/analytics/cost`) can both show an API key ID, yet they answer different questions. Each is populated only when it is listed in `group_by[]`.

**`actor` answers "who is this usage attributed to?"** The endpoint picks one identity by precedence: an attributed user wins, then a service account, then a federated (cloud-platform) identity. The API key is the actor only when none of those applies. If a key authenticates requests that are attributed to a user, `group.actor` shows the user, not the key.

**`api_key_id` answers "which key authenticated these requests?"** It returns that key's tagged ID whichever identity `actor` resolves to. When no API key authenticated the usage, `group.api_key_id` is null.

To total everything that passed through a key, group by `api_key_id`. To see who was behind that spend, group by both dimensions.

Cloud-platform callers are described through `actor`. Such an actor has the type `federated_actor` and a `provider` object naming the trusted provider that asserted the caller's identity. The fields depend on the provider's `type`:

| Provider `type` | Fields | Meaning |
|---|---|---|
| `aws` | `account_id`, `signed_principal` | The AWS account the organization is bound to, and the AWS-signed ARN of the IAM principal that made the requests |
| `azure` | `subscription_id` | The Azure subscription the organization is bound to |
| `gcp` | `project_number` | The Google Cloud project the organization is bound to |
| `oidc` | `issuer` | The federation issuer's URL, which can be null |